Grading criteria held in a Python string can be turned into a reusable file in two lines: one saves the string as markdown, and the other sends that file to the Files API. The returned object carries an ID for the upload. This is how the Anthropic Python SDK stores the rubric for a Claude Managed Agents outcome (beta), using `client.files.upload`:

```python
from pathlib import Path
from anthropic import Anthropic

client = Anthropic()

RUBRIC = """# DCF Model Rubric

## Revenue Projections
- Projects revenue for at least 5 years forward
"""
Path("/tmp/rubric.md").write_text(RUBRIC)
rubric = client.files.upload(file=Path("/tmp/rubric.md"))
```

Afterward, `rubric.id` refers to the uploaded file.